`organization` and `usage_tier` are two of the seven variants of `items.scope` and `items.source` in the `anthropic_effective_spend_limits` data source of the Anthropic Terraform provider, which is in public beta. Their nested schema entries list no attributes at all. The other five variants differ: `organization_service`, `rbac_group`, `seat_tier`, `user` and `workspace` each list one read-only String attribute.